During a Code session in Claude Desktop on 3P, Claude may finish its turn while a tool is still working and later begin another turn with no new message from the user. That pattern means the tool ran as a background job, and the end of the job triggered the new turn. It applies to tools of remote MCP servers that Claude Desktop connects, in version 19.28495.1 or later.